When a first round of searches brings back too few results, the fix is to loosen the query one constraint at a time. Dates are dropped first so that all time is searched, filters on source or location come off next, and less important keywords follow. At the last step only core entity or topic terms are kept. This sequence is what Claude is told to follow under "Query Broadening" in `search-strategy`, a skill in the enterprise-search plugin of the anthropics/knowledge-work-plugins GitHub repository.